Certain contract clauses need review by senior counsel, involvement of outside counsel, or a business decision-maker's sign-off. Any one of three conditions puts a clause in this group: it poses material risk, it trips a defined escalation criterion, or it lies beyond the range the organization considers acceptable. The `/review-contract` skill, found in the Legal plugin of Anthropic's knowledge-work-plugins repository, marks these clauses RED, with the action word Escalate.